**If eSentire catches more attacks with AI, I'd expect its alert volume went up too. Did it?**

It went down. After deploying agentic investigations on its Atlas platform, which runs Claude Opus 4.6, eSentire detected 41% more confirmed attacks per customer while its overall alert volume fell by 11%. Both numbers come from Anthropic's customer case study of the managed detection and response provider, which sums up the result as more real threats caught with less noise. The two figures have different bases: the 41% increase is in confirmed attacks per customer, and the 11% decrease is in overall alert volume.